**Q: I put `name` and `input_schema` directly under `tool` in my `tool_addition` block. Is that the right nesting for Claude's Messages API?**

You're one level too shallow. The `tool` object has `type` set to `tool_definition`, and the tool itself goes in its `definition` field. For a custom tool, `definition` holds the `name`, `description` and `input_schema` you would write in a `tools` entry. The block sits in the `content` array of a `role: "system"` message appended to the conversation:

```json
{
  "role": "system",
  "content": [
    {
      "type": "tool_addition",
      "tool": {
        "type": "tool_definition",
        "definition": {
          "name": "track_parcel",
          "description": "Look up the delivery status of a parcel.",
          "input_schema": {
            "type": "object",
            "properties": { "tracking_id": { "type": "string" } },
            "required": ["tracking_id"]
          }
        }
      }
    }
  ]
}
```

This by-value form is in beta: send the `inline-tools-2026-09-15` header and use a model that supports mid-conversation system messages, such as `claude-sonnet-5-6`.